An `anthropic_access` event that points to a message written before the organization enrolled is not an error. Such events might appear, though nothing guarantees them, so their absence proves nothing about access to older content. Reliable coverage applies to content written to the Claude API on or after the enrollment date. This is the coverage boundary of Access Transparency, the Compliance API record of human views by Anthropic personnel, which makes no promise of being retroactive.